**Gateway spend cap in Claude Code says "resets Dec 1" with no hour. When exactly? And a coworker's message has no date at all.**

How you read the Claude apps gateway's `spend limit reached` message depends on what follows it:

- **A reset time**, such as `resets Nov 30, 4pm (America/Los_Angeles)`: wait until that time.
- **Only a date**, such as your `resets Dec 1`: wait until 00:00 UTC on that date.
- **No time or date**: either the cap is $0, or the gateway runs a version earlier than v2.1.225.

So your block should lift at 00:00 UTC on December 1. Your coworker has no reset to go by and should ask the gateway operator, who sets the cap, to raise it.